**`ANTHROPIC_IDENTITY_TOKEN_FILE` in the MCP tunnel chart**

`ANTHROPIC_IDENTITY_TOKEN_FILE` holds the path from which the setup component of Anthropic's MCP tunnel Helm chart (Claude Platform, research preview) reads a custom OIDC token. The chart sets it to whatever `api.wif.tokenFile` contains. To supply such a token from SPIFFE, Vault, a cloud-SDK sidecar or another identity provider, mount it using `setup.extraVolumes` and `setup.extraVolumeMounts`, then give the mount path to `api.wif.tokenFile`. Without this configuration, the chart projects a Kubernetes ServiceAccount token for setup.